Rarely used tool definitions and inlined tables add input tokens to a Claude API request whether or not the task touches them. The remedy is to send what the job calls for and leave the remainder for the model to retrieve, through tool search with `defer_loading` or through the Files API plus code execution. This approach is called progressive disclosure. None of its techniques applies everywhere: tool search is overhead when schemas total less than roughly 10K tokens, and a sandbox round-trip only adds tokens when there is nothing to extract or compute.